`mcp_tool_listing` is a content block type of the `mcp-client-2026-09-15` beta (Claude API and Claude Models on Google Cloud (Anthropic managed)). When the API fetches MCP servers' tool lists for a response, the response starts with one such block per server fetched. Reading code must step past them, while the replayed assistant message keeps them. In Python, with the response parsed as a dictionary:

```python
content = response["content"]
readable = [b for b in content if b["type"] != "mcp_tool_listing"]
messages.append({"role": "assistant", "content": content})
```